**Profile-grant options of `installWindowsSandboxAsync()` in srt**

`installWindowsSandboxAsync()` in Anthropic Sandbox Runtime (srt) on Windows (alpha) takes options that shape the grant making profile tool directories readable:

```typescript
const r = await installWindowsSandboxAsync({
  srtWin,
  profileExclude: ['.myapp'], // extra paths to keep unreadable
  onProfileGrantProgress: line => console.error(line), // "12/57 top-level item(s) done"
  profileGrantTimeoutMs: 30 * 60_000, // the default
})
```

`profileInclude` (`--profile-include <path>`, repeatable) adds readable directories. `onProfileGrantStart` receives the one-line `windowsProfileGrantNotice()` describing what is about to become readable. With `skipProfileGrant: true` (`windows-install --skip-profile-grant`) no grant is made: sessions still run, and nothing in the profile is readable beyond `filesystem.allowRead`.